**Found our bug with `prefix_diff.py`! I want to show the output in my team demo. Anything to watch for?**

Leave the raw output out of the demo, because it is not safe to share. `prefix_diff.py` compares consecutive Claude API request bodies to find edits that break preserved thinking on models such as Claude Sonnet 5.5. Alongside each `MISMATCH` verdict it prints an attribution line that quotes the content that changed:

```text
messages[2] (user) content[1] (text) removed: {"text":"<reminder>Answer in one sentenc...
```

Run on real captures, those quotes come from your users' conversations. If you need something shareable, the `--json` output of the replay script `drop_block_probe.py` holds no message content and can be passed on once you have searched it for any part of your API key or token.